# Code review: team onboarding notes for Claude Code's ripgrep fallback

A teammate proposed these notes for anyone whose Claude Code search fails because the bundled `ripgrep` search binary doesn't run on their system:

```bash
# macOS
brew install ripgrep
# Ubuntu/Debian
sudo apt install ripgrep
```

**Comment 1: both commands are correct, but three platforms are missing.** Arch users need `pacman -S ripgrep`. Alpine users need `apk add ripgrep`, and the notes should mention that this package is in Alpine's community repository. Windows users install it from PowerShell with `winget install BurntSushi.ripgrep.MSVC`.

**Comment 2: the notes stop after the install.** Readers must also tell Claude Code to use the system copy by setting `USE_BUILTIN_RIPGREP` to `0`.

**Comment 3: add a verification step.** Running `claude doctor` in the terminal settles whether the switch happened. Its Search line should show the path of the system ripgrep, not `OK (bundled)`.

The revised notes list one install command per platform, followed by the check:

```bash
# macOS
brew install ripgrep
# Ubuntu/Debian
sudo apt install ripgrep
# Arch
pacman -S ripgrep
# Alpine (community repository)
apk add ripgrep
```

```powershell
# Windows
winget install BurntSushi.ripgrep.MSVC
```

```bash
# After setting USE_BUILTIN_RIPGREP to 0
claude doctor
```

Approved once these three changes are in.